# How to publish a push-only event type with the MCP Events extension

SEP-3415 (Events Extension, status Final, created 2026-10-05) lets a Model Context Protocol (MCP) client subscribe to things that happen in an upstream system. Its non-normative SDK guidance sketches a Python server SDK, used below. These steps cover an upstream such as PagerDuty that only pushes events and has no change feed to query.

**1. Declare the event as emit-only.** Normally the author writes a check function that looks for changes since a cursor. A push-only upstream leaves nothing to check, so set `emit_only=True` and leave the function out.

**2. Emit once per upstream event.** The webhook handler calls `server.emit()`.

```python
@server.event(
    name="incident.created",
    description="Fires when a new PagerDuty incident is created",
    emit_only=True,
    input_schema={ ... },
    payload_schema={ ... },
)
class IncidentCreated:
    pass

async def on_pagerduty_webhook(payload):
    server.emit(Event(name="incident.created", data={...}))
```

**3. Size the ring buffer.** Polling clients still need something to read. SDKs SHOULD keep an in-memory ring buffer holding a bounded window of emitted events for each event type, and `events/poll` reads from it. The window can be limited by time, by count or by both.

```python
server = MCPServer(
    emit_buffer=EmitBuffer(
        max_age=timedelta(minutes=10),
        max_events=10_000,
    ),
)
```

Here `max_age` retains ten minutes of events, and `max_events` caps each event type at 10,000.

**4. Expect gaps after a restart.** A cursor is the marker that a client uses to resume. For an emit-only type it is a sequence number local to the buffer and scoped to the process. Restarting the server invalidates every cursor, and clients get `truncated: true` (events were skipped) with a fresh cursor. Events emitted during the downtime cannot be recovered.